Autoscaling stays off after stopped self-hosted Claude Managed Agents servers on Kubernetes are restarted with `--set server.autoscaling.enabled=false --set server.replicas=2`. Restoring it needs one more step once those servers are ready: run the server's `helm upgrade` again and leave both options out. Expect to see just one server for a moment when you do. Helm may also report a conflict along the way, in which case the documented fix to follow is the one for `.spec.replicas` conflicts.